**I assumed `/change-request` in Anthropic's Operations plugin was only for software deployments. Is that the whole scope?**

No, deployments are one of four situations that the change-request skill is meant for. The skill, part of the Operations plugin in Anthropic's anthropics/knowledge-work-plugins repository, is intended for proposing a system or process change that needs approval, for preparing a change record for review by a CAB (change advisory board), for documenting risk and rollback steps before a deployment, and for planning stakeholder communications for a rollout. The first of these names process changes alongside system changes, so a change to how a team works is in scope when it needs approval.